`allowedWorkspaceFolders`, `blockReadsOutsideWorkingDirectories`, `allowedEgressHosts`, and permission rules are policies on files and network that don't apply to a command that a plugin hook runs on the host in a Claude Desktop SSH remote session. Claude Desktop copies plugin hooks from the device, and they run on the host as the SSH user, outside the sandbox. Check this limit before relying on these policies in remote sessions.